The controller at a mid-sized landscaping company handles the books in Brex and has started using Claude for other office work. She wonders whether the two can be linked so that some of the company's money chores stop being manual. The Claude marketplace has a listing for exactly this: Brex, which carries the tagline "Intelligent finance automation." Its stated purpose is to connect Brex to Claude for automating a company's finances. To set it up, she opens the Brex listing in the Claude marketplace and uses its "Add to Claude" link, which opens in a new tab. The listing also names the tools the integration provides, such as `list_my_expenses` and `get_expense_policy`, so she can see what it covers before adding it.